**Seeing `thinking_mismatch_allowed` in `input_transformations`. Was my thinking block dropped?**

It wasn't. That entry names a thinking block that failed the prefix check yet reached the model unchanged, because the API didn't enforce the check on that request. A failure points to an edit in what came before the block: `system`, `tools`, or earlier messages. The entry type was added to `input_transformations` on September 14, 2026, as its second type, and it comes with the `thinking-binding-controls-2026-08-01` beta header. Log these entries and use them to find the places where your application makes such edits. Do that before you enforce the check with `prefix_mismatch_behavior`.